**Q: Porting my `.with_streaming_response` code to the async client of the Anthropic Python SDK. What needs `async` and what needs `await`?**

Three rules cover it. Open the context manager with `async with`. Loop over the `iter_` methods (`.iter_bytes()`, `.iter_text()`, and `.iter_lines()`), which deliver the HTTP body in pieces, with `async for`. Await the other body-reading methods, such as `.read()`, `.text()`, `.json()`, and `.parse()`.

```python
import asyncio
from anthropic import AsyncAnthropic

client = AsyncAnthropic()


async def main() -> None:
    async with client.messages.with_streaming_response.create(
        max_tokens=1024,
        messages=[{"role": "user", "content": "Hello, Claude"}],
        model="claude-opus-5-6",
    ) as response:
        async for line in response.iter_lines():
            print(line)


asyncio.run(main())
```

If you want the parsed message instead of lines, replace the loop with `message = await response.parse()`.